Some attendees of an online cooking workshop cannot get into the video session, and the backend developer on call has no error messages to work from. He wants to know how the join token should be handled and how to see what is failing.

The workshop runs on the Zoom Video SDK UI Toolkit, which joins a session with a JWT (JSON Web Token). For a session that doesn't join, the UI Toolkit troubleshooting page in the partner-built Zoom plugin for Claude, found in the anthropics/knowledge-work-plugins repository, gives four pieces of advice. Generate the JWT server-side. Keep its TTL, the time to live before it expires, short. Check for clock skew, meaning clocks that disagree about the time. Log the join errors surfaced by the toolkit callbacks.

The same page lists an expired JWT among the common causes, and logging gives him the errors he lacked.